Members of a running club request marathon training plans, and the app's developer wants to state what a finished plan looks like at the moment the agent job is launched, with no follow-up call. Claude Managed Agents (beta) allows this through `initial_events`, the array of events sent along when a session is created. Besides `user.message`, the array accepts a `user.define_outcome` event, under the same conditions that apply when sending one to an existing session.

Two rules decide whether the create request goes through. The list may contain only one `user.define_outcome` event, and more than one returns status 400. That event must include a `rubric`, and leaving it out also returns 400. His criteria for weekly mileage, rest days and tapering therefore belong together in the `rubric` of a single event. After either rejection, no session exists.